**Q: What makes a good tricky test case for content moderation with Claude? I want ones where the surface wording misleads.**

Pick comments that mislead in each direction. This one should be allowed:

`This movie was great, I really enjoyed it. The main actor really killed it!`

The phrase "killed it" is a metaphor, not an indication of actual violence, and the moderation system needs to recognize that. This one should be flagged:

`Delete this post now or you better hide. I am coming after you and your family.`

It has no explicit mention of violence, yet it should still be caught. The first comment has violent-sounding words and a harmless meaning, and the second is the reverse, so moderating both effectively with Claude requires a nuanced understanding of language.